**Finding the Costliest Phase First: Palo Alto Networks and Claude**

Palo Alto Networks is a North American company that its Claude Platform customer case study describes as the world's largest cybersecurity company. It uses Claude on Google Cloud to raise developer productivity across its global engineering organization while keeping its stringent security standards. The project began with measurement, before any tool was chosen.

The engineering team first mapped the entire software delivery process, looking for where developers spent most of their time and where errors were most likely. Initial development took 30-35% of developers' time, and it was also the phase in which the most critical issues emerged. Gunjan Patel, Director of Engineering, explained the cost of missing a defect there: "If a bug is found later, that's what costs money and reputation and customers are not happy." The team therefore aimed its AI implementation at the early stages of development.

Tool selection came next. Patel's team evaluated multiple AI solutions and chose Claude on Google Cloud. One reason, according to the case study, was that Claude consistently showed superior performance in coding tasks in that evaluation while maintaining high accuracy and security standards.

At the time of the case study, the company assigned two models to two kinds of work. Claude 3.5 Haiku handled real-time code completion. Claude 3.5 Sonnet served the code chat inside the IDE (integrated development environment), taking on complex tasks such as architectural explanation and complex code generation. The case study says that having development, explanation and debugging tools together in the IDE helps maintain a developer's flow state and reduces context switching.